Marta builds internal tools for a furniture manufacturer. Her colleagues want to ask questions about a long annual report, and for now she finds the right passage by hand and pastes it into a prompt. The approach that automates this is retrieval-augmented generation (RAG), which retrieves relevant text and gives it to Claude as context. Claude Academy's "Building with the Claude API" course lays out the full pipeline in six steps:

1. Chunk the source text into manageable pieces.
2. Generate embeddings, which are lists of numbers, for the chunks.
3. Store the embeddings in a vector database.
4. Embed the user's query.
5. Find the stored embeddings most similar to the query embedding.
6. Build a final prompt from the question and the retrieved chunk, and send it to Claude.

Steps 4 through 6 replace Marta's manual searching and pasting.